A structured outputs request carried over from Claude Opus 4.1 or Claude Opus 4.5 can get a 400 error on Claude Opus 5.6 because of where its format is placed in the request body. Adding the beta header `structured-outputs-2025-11-13` avoids that error. The migration step, though, is to relocate the value to `output_config.format` (`OutputConfig.Format` in Go and C#, `outputConfig.format` in PHP and Java, `output_config.format_` in Ruby). The deprecated parameter behind the failure is `output_format`.